An instructional coach at a middle school has been getting the same hallway question for weeks: "You seem comfortable with AI. Could you show the rest of us?" She has finished AI Fluency for pK-12 Educators on Claude Academy and uses what she learned every day, but teaching it to a room of peers feels like a different job.

The course built for that step is AI Fluency for pK-12 Train the Trainer, also on Claude Academy. The first course develops an educator's own fluency. The Train the Trainer course turns that foundation outward and prepares her to facilitate an AI fluency session for colleagues. She should begin with its introductory lesson, then continue to the lesson titled Train the trainer kit, which lays out everything included and how to use it to run her session.